**Stopping a mod from coming back on resume**

To prevent a Claude-written mod from loading the next time you pick up a Claude Code session, delete the mod's directory from the session's mods folder, found under `~/.claude/dev-mods/` by session ID. This step is needed because a mod, an event-handling plugin for v2.1.287 or later, can load with no prompt when its session is resumed. That holds for an interactive resume and for one done with `claude -p`.